A general rule against internal tags is the more effective prompt wording for tag leakage on Claude Opus 5. Tag leakage occurs with thinking disabled, when the model can emit `<thinking>` tags or other internal XML tags into its visible response. The general form reads:

```text
Do not include internal or system XML tags in your response.
```

Instructions that call out thinking tags by name work less well than this wording, so avoid naming those tags specifically in the prompt.